**Does `all` shut off Compute Engine completely?**

*I figured setting the self-hosted Agent Proxy's dangerous-calls variable to `all` means sessions can't reach Compute Engine as the proxy. True?*

Not quite. With `SELF_HOSTED_AGENT_PROXY_BLOCK_DANGEROUS_CLOUD_CALLS` set to `all`, every block type is active, but most Google Cloud Compute Engine `GET` reads still go through for sessions using a `gcp_access_token` entry, which runs calls as the proxy's own identity. The `compute` type targets Compute Engine calls that write, or that read a VM's serial console output or screenshots, while `read-only` lets `GET` and `HEAD` reads pass.

Apply the Google Cloud role limits to the identity before you list Compute Engine in the entry's `allowed_hosts`, and rely on those roles rather than on the best-effort blocks.